**Margin notes for an architecture sketch of a Claude Enterprise MCP tunnel**

An engineer drawing an MCP tunnel for Claude Enterprise has four arrows to label. The tunnel connects Anthropic to a tunnel client and a proxy in the organization's network, and the proxy forwards requests along named routes to MCP servers.

*Arrow 1, tunnel client to Anthropic, on connect.* The client reports the tunnel ID, its own version and the proxy's version. The names chosen for the routes, such as `docs`, go along too. A Helm deployment adds the chart version to this report.

*Arrow 2, Anthropic choosing a tunnel.* Anthropic is responsible for sending Claude's requests only to tunnels that the organization owns, and for restricting tunnel access so that only Anthropic can send requests. A system between Anthropic and the proxy can still inject requests despite that restriction, so each MCP server must authenticate its callers.

*Arrow 3, the TLS session to the proxy.* Anthropic validates the server certificate against the organization's certificate authority (CA) before any request goes to the proxy. The organization's side of this arrow is guarding the TLS private keys and replacing both the server certificate and the CA in time.

*Arrow 4, proxy to MCP servers.* Network access to the proxy and to the servers is for the organization to restrict.

A footnote belongs under the whole sketch. The encryption key covering the MCP requests and responses depends on the key coverage of the Claude product that sends them, so the label has to name that product.